**What does the outreach-composer skill do when there's nothing specific to say about a prospect? Make something up?**

No. The Slop Test, a reference file of the outreach-composer skill in Anthropic's Small Business plugin (in the knowledge-work-plugins repository), tells Claude not to manufacture a hook. A hook is the specific reason for writing, such as a permit filing or a mutual customer. Sometimes a draft genuinely has none: no signal, no connection, nothing specific. In that case Claude is instructed to do two things. It writes a shorter message that is honestly cold, and it tells the business owner that the message is cold.